Twice already, the maker of a beekeeping hive-log service has destroyed his VM and built a new one with blank disks, pointing each build at the same tunnel ID. A third clean build is planned for tonight.

He needs one Console step first. An MCP tunnel on Claude Platform (research preview) is capped at two active certificates. The setup component, the Docker Compose service that provisions the tunnel under programmatic access, generates and registers a new certificate authority (CA) in only two cases: `data/` is empty, or `TUNNEL_ID` has changed. Each blank build met the first case, and he revoked nothing, so both slots are taken. He revokes one certificate in the Claude Console, then runs:

```bash
export TUNNEL_ID=tnl_...
docker compose run --rm setup
```

Had the earlier `data/` and `TUNNEL_ID` been kept, setup would have reused the stored CA.